**For safety, shouldn't every Managed Agents tool be set to ask for approval before it runs?**

Not every tool. Claude Managed Agents (beta) has a per-tool setting, `permission_policy`, and the recommended value is `auto` on most tools. The field is `permissionPolicy` in the Java and PHP SDKs and `PermissionPolicy` in C# and Go.

Switch a tool to `always_ask` when either of these is true:

1. You cannot undo the changes the tool makes outside the sandbox.
2. Text relayed from an end user should not, on its own, be enough to make the tool run.

Go through the agent's tools one at a time with those two tests. A tool that permanently changes a record in an external system meets the first test and belongs on `always_ask`.